**Meeting minutes: what to inspect before our agents move to Claude Fable 5.2**

**Why we met.** In Anthropic's testing, some instructions and interventions built for earlier models raised cost, caused side effects, or stopped working on Claude Fable 5.2. The review covers seven areas: delegation instructions, token budgets shown to the model, code that edits earlier turns, "treat that answer as done" lines, instructions to think less, writing style rules, and accumulated rules, notes and memories. Four were discussed today.

**Delegation.** Marco will read the system prompts, skills and agent files before the migration, because standing orders to hand work to subagents can sit in any of them. Lines we no longer need come out if Claude Fable 5.2 delegates too much in testing.

**Budget text.** Our harness prints a token budget and the remaining amount into the prompt. The size of that budget changes what Claude Fable 5.2 spends, and Anthropic saw lower cost at equivalent performance after removing a large one on coding tasks at `high` and `xhigh` effort. Lena asked whether this applies to the Claude API's task budgets. It does not, because the testing covered prompt text only and left out that beta feature. She will run our tasks without the text.

**Chat prompt.** It still has two sentences from Claude Opus 5.5 that call the earlier answer done and point thinking at the new message. At `high` effort, Anthropic found that they reduced Claude Fable 5.2's follow-up thinking and made it far less likely to flag its earlier mistakes. We want re-examination, so they go.

**Memory.** Cautions have piled up, some possibly written by the model. Expired ones get deleted, and absolute rules get a scope and a reason. One stuck agent may be restarted with trimmed memory and notes.